The sample in Anthropic's May 2026 Claude Cowork usage study covered use among external organizations, not individuals. Even so, Anthropic cautioned that it does not purely represent workplace activity, because some of the sampled sessions were personal and non-work. Personal assistance, hobbies, and companionship-style conversations together accounted for roughly 5% of the sessions collected between May 11 and 31, 2026.